# Worked example: a documentation contributor seeks MCP Maintainer status

Priya has been a Member of the Model Context Protocol (MCP) project for eight months, mostly writing documentation. She checks her case against SEP-2148, the MCP Contributor Ladder, a Final process proposal created on 2026-01-15.

**Does documentation work qualify?** It does. All contribution pathways can lead to Maintainer, and the scope aligns with the contribution type, so her scope would follow her documentation work.

**Does she meet the requirements?** Eight months clears the minimum of 6 months as a Member, provided her contributions were sustained and high in quality, though the minimum guarantees nothing. She must also show leadership in working groups or significant initiatives and an ability to represent MCP's interests above her employer's. She needs a deep grasp of the MCP vision, roadmap and design principles, and an understanding of how her area affects real-world AI integration and model interaction patterns. Security and governance onboarding must be complete.

**Who backs her?** An existing Maintainer or Core Maintainer sponsors her, and Core Maintainers approve.

**What does she gain?** As steward of an area, she gets merge privileges for it, release participation, a place in roadmap and prioritization discussions, the ability to sponsor new Maintainers, and a `MAINTAINERS.md` listing.

**What does she take on?** She owns area health, such as test stability and documentation currency, plus release processes and milestone planning for her scope. She reviews escalated decisions promptly, mentors Members and future Maintainers, and stays active in governance, GitHub issues and Discord. She engages with her area's ecosystem and stakeholders, represents MCP externally when appropriate, and ensures that proposals reaching Core Maintainers are refined and account for ecosystem-wide impact.